**Worked example: assembling a release-report agent in TypeScript, mid-November 2025**

A team wanted an agent that read merged code changes, called internal tools and produced a report in the company's format. These were its five choices on the Claude API, given what had shipped by November 14, 2025.

1. **Model.** Claude Sonnet 4.5, launched September 29, 2025 as Anthropic's best model of the time for complex agents and coding, fit the task. The team also weighed Claude Haiku 4.5 (October 15, 2025), then the fastest and most intelligent Haiku model, built for real-time, high-volume and cost-sensitive work needing strong reasoning.

2. **Output shape.** The dashboard needed schema-conforming data, which the structured outputs beta guaranteed through JSON outputs; strict tool use did the same job for tool inputs. At its November 14 launch the beta supported Claude Sonnet 4.5 and Claude Opus 4.1, with the header `structured-outputs-2025-11-13`. Claude Haiku 4.5 gained support only on December 4, 2025, which settled step 1 in favor of Sonnet 4.5.

3. **Tool handling.** The TypeScript SDK's tool helpers, in beta since September 17, 2025 alongside the Python SDK's, supplied type-safe input validation and a tool runner that handled tools in the conversation automatically.

4. **House format.** The reporting workflow became a custom Skill, a folder of instructions, scripts and resources uploaded through the Skills API's `/v1/skills` endpoints. Agent Skills had been in beta as `skills-2025-10-02` since October 16, 2025, and the team enabled the code execution tool because Skills required it.

5. **Output length.** Input size varied weekly. The `model_context_window_exceeded` stop reason, introduced September 29, 2025, let the agent request the maximum possible tokens without calculating input size.